# Troubleshooting: the MCP Inspector answers 403

**Symptom.** Connecting from the MCP Inspector's web UI fails with `403`. The Inspector checks the browser's origin (scheme, host and port) against an allow-list, so the first step is to find what changed the address.

**Cause 1: a remapped Docker port.** With `-p 127.0.0.1:8080:6274`, the browser's origin is `http://localhost:8080`, while the port inside the container is still `6274`. Choose one fix:

```bash
-e CLIENT_PORT=8080 -p 127.0.0.1:8080:8080
# or keep the remap and add:
-e ALLOWED_ORIGINS=http://localhost:8080,http://127.0.0.1:8080
```

**Cause 2: TLS or a reverse proxy.** The `Origin` header now carries the public origin, which differs from the host the Inspector binds. Set `ALLOWED_ORIGINS=https://inspector.example.com`. Some proxies also rewrite `Host`. If the rewritten name is absent from `ALLOWED_ORIGINS`, the backend still returns `403` until you add `MCP_INSPECTOR_ALLOWED_HOSTS=inspector.example.com`. The form `.example.com` covers a domain and its subdomains.

**Cause 3: loopback stopped working after you set the variable.** `ALLOWED_ORIGINS` overrides the default list and adds nothing from it. Name every origin you browse from, loopback forms included:

```
ALLOWED_ORIGINS=http://localhost:6274,http://127.0.0.1:6274,http://192.168.1.50:6274
```

**Cause 4: an entry was discarded.** An entry written without its scheme, such as `inspector.example.com`, is dropped with a warning. Write `https://inspector.example.com` instead.

**What does not help.** Emptying `ALLOWED_ORIGINS` leaves the check running and restores the default list. The Inspector has no option that switches origin validation off, so the origin you use has to be on the list.